The Usage and Cost Analytics API from Anthropic can yield an organization's effective realized per-token rates for the Claude API. It takes two reads over one date range:

```
GET /v1/organizations/analytics/cost
GET /v1/organizations/analytics/usage
```

The first returns amounts in cents and the second returns token counts. Dividing each amount by its matching token count gives the rate. These are report reads, so they consume no tokens. They do require a credential for the API, which depends on organization type and platform; individual accounts have none.